**I started linking our Google Cloud project in the Verification Portal, but I have no IAM rights. Can I finish it?**

You'll need help for the middle step. After a link is started in Anthropic's Verification Portal, the portal gives instructions that must be carried out by a person able to manage IAM in the Google Cloud project, or in the AWS account if that's what you're linking. Pass those instructions to that colleague. When they're finished, the job comes back to you: whoever started the link returns to the portal and completes the verification. You'll know it worked when the portal lists the project or account as **Linked**. Until then, the link is incomplete.